**Budget is tight. Should I always pick the cheapest way to grade outputs in my Claude app's eval?**

Pick the cheapest method that actually measures the thing you care about. An eval for a Claude-powered app has four grading options, roughly in order of rising cost:

1. A programmatic check, where code tests the output.
2. Pairwise blind comparison, where a judge chooses between two outputs.
3. A model-graded pointwise rubric, where a second Claude call scores one output.
4. A human spot-check of a small hand-graded subset.

The deciding question is whether the output space is constrained or open-ended. A label from a closed set can be checked in code. A property that needs judgment cannot, and cost shouldn't push you into a programmatic check for it.